`excludedCommands` is a `list[str]` in the Python Agent SDK's sandbox settings, default `[]`, naming commands that bypass sandbox restrictions. When an entry applies, the call is taken out of the sandbox automatically and the model plays no part. `allowUnsandboxedCommands` works differently: the model has to ask by setting `dangerouslyDisableSandbox` in the tool input, and Claude Code evaluates permissions for that request.

```python
sandbox_settings = {
    "enabled": True,
    "excludedCommands": ["docker *"],
}
```